**`--tool-args-json` in the MCP Inspector CLI**

`--tool-args-json` gives `--method tools/call` the whole argument object at once and skips `key=value` parsing, so `{"zip":"10001"}` sends the string `"10001"` and not a number. It is mutually exclusive with `--tool-arg`, the MCP Inspector CLI's per-key flag. One caveat applies: schema conversion still runs on string values. A string stays a string only when the tool's input schema types that property as a string or doesn't declare it. `<server>` below stands for the server target.

```bash
mcp-inspector --cli <server> --method tools/call --tool-name mytool \
  --tool-args-json '{"zip":"10001"}'
```